Output grows as an engineer runs more Claude Code instances side by side, so the controls over them need to live in the repository's configuration. Every session is covered by the hooks and permission settings kept there. Each session's activity is also recorded in logs and credited to the engineer who ran it. These are the governance considerations for parallel sessions in Claude Code.